**Q: What kind of credentials should agents get by default? We're a small team and nobody here has run a certificate authority.**

The baseline in Anthropic's "Zero Trust for AI Agents" guide is short-lived credentials issued by an identity provider: tokens that expire in minutes rather than days, with automated refresh so operations continue without long-lived secrets.

Where resources permit, the guide recommends a Certificate Authority that enrolls agents, issues short-lived certificates and maintains Certificate Revocation Lists or OCSP responders for real-time validation. For organizations without PKI (public key infrastructure) expertise, like yours, it points to cloud-native managed identity services and secret management platforms like HashiCorp Vault. These provide automated credential rotation and centralized revocation without the overhead of running a certificate authority.